An IT administrator looks after developer laptops that run macOS, Linux, WSL 2 and native Windows. Several developers want their Claude Code sessions to pass notes to one another, and he is hunting for the switch that turns this on.

There is nothing to enable. The feature is Claude Code's cross-session messaging, and it is already on in any session that meets the requirements. The minimum version depends on the platform:

- macOS and Linux, including Linux inside WSL 2: Claude Code v2.1.224 or later.
- Native Windows: Claude Code v2.1.234 or later.

A developer on v2.1.230 would therefore meet the version requirement inside WSL 2 but fall short on native Windows. Version is not the only condition, because the feature has provider requirements too. His job is to bring each laptop up to its platform's minimum and confirm that the provider qualifies.